**Romanized Hindi prompts, uneven results**

*Getting patchy Hindi output from Claude. I send Hindi typed in Latin letters with a one-line instruction. Is there some multilingual trick I'm missing?*

Start with ordinary prompt engineering. General prompting techniques for Claude also improve the quality of multilingual output, so give your Hindi prompt the same care as an English one.

Then add the practices specific to language work:

- Submit the text in its native script instead of a transliteration.
- State the input and output languages explicitly, with the response language in the system prompt.
- For more fluent wording, ask for "idiomatic speech as if it were a native speaker."
- Account for cultural and regional context, which effective communication often needs beyond pure translation.